**Does Anthropic's knowledge-work-plugins repo have anything on working with Zoom cloud recordings?**

Yes. The knowledge-work-plugins GitHub repository holds a Zoom plugin under `partner-built/zoom-plugin`, a Claude plugin for planning, building and debugging Zoom integrations. Its rest-api skill includes a reference file, `partner-built/zoom-plugin/skills/rest-api/references/recordings.md`, titled "REST API - Recordings". That file covers the Zoom REST API endpoints for accessing and managing Zoom cloud recordings: listing a user's recordings, getting a meeting's recordings, deleting recordings and downloading them. It also describes the recording file types that a response contains and names the two required scopes, `recording:read` and `recording:write`.